**Q: Found a system card that mentions Claude Opus 5.6. Where's the separate one for Claude Sonnet 5.6?**

You already have the right document. Anthropic covers Claude Opus 5.6 and Claude Sonnet 5.6 in a single shared system card, its detailed documentation for the two models. The title is "Claude Opus 5.6 and Sonnet 5.6 System Card", and the address is https://www.anthropic.com/document/claude-opus-5-6-sonnet-5-6-system-card. Note the `/document/` segment in the path. Expecting two files is understandable, because Claude Opus 5.5 and Claude Sonnet 5.5 did each get their own card. For version 5.6, one link serves both the Opus and the Sonnet model.